**Q: We've set up our own runners for Claude Code cloud sessions, but people keep choosing Anthropic-hosted environments. Can we remove those from the picker?**

Yes. An Owner can hide Anthropic-hosted environments from the **Cloud environments** page at claude.ai/admin-settings/cloud-environments. The change covers the whole organization, and it leaves self-hosted environments, where sessions run on runners inside your network, as the only option in the picker. It doesn't restrict who can use them: any member of your Anthropic organization can dispatch a session to any of its environments. Claude Code self-hosted environments are in public beta on Team and Enterprise plans.